**Annotated configuration file for a Claude Mythos 5.1 service**

A verified organization keeps its model settings in one YAML file. The keys are the team's own names, and the values describe Claude Mythos 5.1.

```yaml
model_ids:
  claude_api: claude-mythos-5-1
  microsoft_foundry: claude-mythos-5-1
  google_cloud_google_managed: claude-mythos-5-1
  google_cloud_anthropic_managed: claude-mythos-5-1
  amazon_bedrock: anthropic.claude-mythos-5-1
  amazon_bedrock_runtime: global.anthropic.claude-mythos-5-1
default_effort_on_claude_api: high
sync_max_output: 128K
send_output_300k_beta_header: false
```

**`model_ids`.** The first four entries repeat one value, since the Claude API, Microsoft Foundry and both versions of Claude Models on Google Cloud (Google managed and Anthropic managed) take the bare ID. The two Amazon entries differ from it and from each other. Amazon Bedrock puts `anthropic.` in front, and Amazon Bedrock (bedrock-runtime) puts `global.anthropic.` in front.

**`default_effort_on_claude_api`.** The effort parameter steers how much the model thinks. This line records its Claude API default, which is `high` for Claude Mythos 5.1 and also for Claude Fable 5.2. A sibling file for Claude Opus 5.6, Claude Sonnet 5.6 or Claude Haiku 5.5 would say `medium`. A model with no listed default does not support the parameter, so its file should omit the key.

**`sync_max_output`.** The 128K-token ceiling applies to the synchronous Messages API.

**`send_output_300k_beta_header`.** The flag refers to `output-300k-2026-03-24`, a beta header that raises output to as much as 300k tokens on the Message Batches API. It stays `false` because Claude Mythos 5.1 is not among the models named for it. Those are Claude Haiku 5.5, Sonnet 4.6, Sonnet 5, Sonnet 5.5, Opus 4.6, Opus 4.7, Opus 4.8, Opus 5 and Opus 5.5.